**Q: Running our commerce agent's whole eval suite on every PR takes forever. What should CI actually run?**

Anthropic's guide to the anatomy of effective commerce agents (September 2026) agrees that the full suite on every pull request is too slow and too expensive to survive. It says to build a CI set instead. The core holds the highest-traffic requests and every safety case, and the rest depends on what changed:

- **A skill:** its own cases and its neighbors' boundary cases.
- **A tool:** every case that calls it.
- **The shared prompt:** the full suite, since everything reads the system prompt.

A team contributing a skill also contributes its cases, including negative cases and boundary cases against neighboring skills.